Two things can leave you without a tool call after you move forced tool use to Claude Sonnet 5.6. First, the model may answer directly, and your code has to handle that reply. Second, the response may stop before it reaches the call, which you guard against by setting an effort level and leaving room for thinking. The first case comes from the substitute for forced tool use: Claude Sonnet 5.6 rejects the `any` and `tool` types, so you say in the prompt when to use the tool and send `tool_choice: {"type": "auto"}`, which carries no guarantee.